An IT director is about to let an AI agent into live company systems. Her safeguard so far is a rule that a person approves the agent's actions, and she wants to know whether that is enough and what else she should plan for.

Anthropic's piece "How Anthropic secures its agents" gives the company's own position. Giving an agent real access, it says, means planning for three things: overreach, hijacking and misuse. On her approval rule the piece is direct: "Human approval alone won't catch all of them." For that reason Anthropic starts from what it calls a harder assumption, that any single layer can fail. Applied to the director's plan, Anthropic's view treats the approval step as one layer that can fail like any other, and it gives her three named risks to plan against.